**Formatter and linter for anthropic-sdk-rust: rustfmt and Clippy, I assume?**

That's right. In the Anthropic SDK for Rust, rustfmt handles formatting and Clippy handles linting. The project's contributing guide asks you to run two scripts from the repository before you submit:

```sh
./scripts/format
./scripts/lint
```

These two tools and scripts are what the guide lists under its code style heading, and its pull request steps refer back to those guidelines when they tell contributors how to make their changes. Running both scripts is therefore part of preparing any pull request for anthropics/anthropic-sdk-rust.